An IT helpdesk product includes a setup wizard that tests a customer's plugin management connection. Its developer wants a clear message for each failure, and so far every failed test shows "check your URL", which sends customers hunting for typos.

Two Plugins API responses can point to the customer's organization instead of the address:

- `400` with `this endpoint is not supported for this organization type` means that the organization is not a Claude Enterprise organization. The API is unavailable to Claude Platform (Claude Console) organizations.
- `404` is returned when the API is not enabled for the organization, so that the endpoints read as nonexistent.

A missing resource also returns `404`, so the status alone is ambiguous. The wizard should test with `GET /v1/organizations/plugins`, whose path contains no ID that could be wrong. A `404` there should prompt the customer to check whether the API is enabled.